"Living code" is the phrase Bill Pieroni, DXC's Global AI, Strategy & Growth Executive, uses for what he envisions insurance regulation becoming. In his vision, regulation itself would update as the rules change, so the friction of regulatory change would disappear where it originates. Anthropic's customer story about DXC's use of Claude presents this as Pieroni's vision for the future rather than something already in place.